**How do I get a list of what's coming due in our IP portfolio, and can I look further out than three months?**

Run the portfolio skill's report mode, Mode 2, in the ip-legal plugin from Anthropic's claude-for-legal GitHub repository:

```
/ip-legal:portfolio --report [--days 30|60|90|180]
```

The default window is 90 days, so `--days 180` gives you a longer horizon. The skill instructs Claude to refresh the computed deadlines for every asset in the register before producing the report, and not to rely on stored dates alone. The computed dates are reference only, so each one should be verified against the USPTO, WIPO or the registry of record before you file or pay.